**Who controls what: developer, agent and platform**

Advisors and workflow runs in Claude Managed Agents (beta, header `managed-agents-2026-04-01`) divide control among three parties. An advisor is a model that the session's primary thread can ask for strategic guidance during a turn: to plan an approach, get past an obstacle, or review work before finishing. A workflow run is a program, written by the agent, that the server runs in the background across many agents. Amazon Bedrock offers neither advisor models nor the `multiagent_20261001` type that workflow runs need.

| Action | Controlled by |
| --- | --- |
| Saying when help is wanted | Developer, in the system prompt |
| Starting a workflow run | Agent |
| Spawning the advisor thread and composing its input | Platform |
| Interrupting a consultation | Client, with `user.interrupt` |

**The developer guides.** A line such as "Consult the advisor before major backend design decisions." tells the agent when to ask. An instruction to describe a run's phases and agent counts and then wait for a go-ahead is guidance of the same kind. Runs have no approval step, so the wait isn't enforced.

**The platform runs consultations.** Since the agent doesn't send the input, the session's event stream shows no `agent.tool_use` and no `agent.thread_message_sent` for it. The usual sequence is `session.thread_created`, `session.thread_status_running`, `agent.thread_message_received` with the advice, `session.thread_status_idle` (`stop_reason: end_turn`) and `session.thread_status_terminated`, as the thread closes itself.

**The client can cut in.** A `user.interrupt` carrying the advisor thread's `session_thread_id` drops that one consultation. Sent at session level, it terminates the advisor thread with no advice delivered. A failed or interrupted consultation never fails the agent's turn; the agent gets a generic failure notice and continues.